**Q: Planning a bulk migration through the Claude Tag API. What throughput can I expect, and will it eat into our other Admin API limits?**

It won't: the Claude Tag API's limits are separate from your organization's other Admin API limits. This beta API for Claude Enterprise organizations gives each organization two budgets, one for reads and one for changes:

| Budget | Covers | Burst | Refill |
| --- | --- | --- | --- |
| Reads | Every `GET` | 120 | 2 per second |
| Changes | Every `POST` and `DELETE` | 60 | 1 per second |

After the initial burst of 60, plan on about one write per second. All of the organization's keys draw from the same two budgets, so other jobs running during the migration reduce your share. Exhausting either budget returns `429 Too Many Requests`.